Splitting workloads across several workspaces in one Google Cloud project leaves a self-hosted worker's reach unchanged when Claude Managed Agents (beta) is used on Claude Models on Google Cloud (Anthropic managed). A worker meant for one workspace is not confined to it. The cause is the worker's IAM role, whose scope takes in all the workspaces of the project.